Someone at an aquarium-supply shop proposes rewriting the system prompt of the fish-care agent. The teammate reviewing the pull request wants to see its effect on the live Claude API resources without touching them.

A pull request job can run the `ant` CLI's `ant apply` command, which syncs resources with files, in preview form:

```bash
ant apply --dry-run .
```

`--dry-run` prints the detailed plan, meaning the fields of each new resource and a field-by-field diff of each update, and then exits. No resource changes, and the lockfile `claude-lock.json` is not written.

The output is informational only. The command exits with code 0 even when the plan is blocked, for example because the agent was edited in the Claude Console. A passing job therefore proves nothing about whether the change can be applied. The reviewer has to read the plan and look for `This plan cannot be applied:`.